An open-source data-notebook tool lets people export a Claude session to a file and share it. Each user brings their own Claude API account. When a colleague resumes a shared session, the earlier reasoning is discarded, although the file is byte-for-byte intact.

The cause is the account that sent the blocks. Add the beta header `thinking-binding-controls-2026-08-01` and read `input_transformations`, the Messages API response array that lists dropped or failed `thinking` blocks. A block sent by another account is reported with the reason `organization_binding_mismatch` when it comes from Claude Fable 5.2, Claude Mythos 5.2, Opus 5.6, Sonnet 5.5+ or Claude Haiku 5.5:

```json
{"type": "thinking_dropped", "path": "messages.3.content.0", "reason": "organization_binding_mismatch"}
```

The dropped block is not billed. An altered history would show `prefix_binding_mismatch` instead.